The SDK-rendered approach (`ICustomizedVideoContainer`) is what the Zoom plugin's Meeting SDK (Windows) skill recommends for standard meeting applications, for apps that need a meeting window with video, for rapid development with less code, and for cases with no need for pixel-level access. It has limits. Raw video frames are not accessible, custom filters and effects cannot be applied, and video cannot be rendered in the developer's own graphics engine. Each container has a single rendering surface, and individual videos cannot pop out into separate windows because elements are regions within one container.